**Q: Setting up the Claude Code GitHub Action on Amazon Bedrock. Do I paste my AWS access key and secret key into repo secrets?**

No. The only AWS secret that the Bedrock setup needs is `AWS_ROLE_TO_ASSUME`, and its value is the ARN of an IAM role. That role is trusted by a GitHub OIDC identity provider in your AWS account. OIDC (OpenID Connect) is the mechanism by which GitHub issues a token to the workflow, and AWS exchanges that token for short-lived credentials on each run. As a result, your repository holds no long-lived cloud credential. Add the secret in the repository where the Claude Code GitHub Action runs, then reference it in the credentials step:

```yaml
role-to-assume: ${{ secrets.AWS_ROLE_TO_ASSUME }}
```

If you authenticate to GitHub with a custom GitHub App, you also add `APP_ID` and `APP_PRIVATE_KEY`.